Priya designs pump housings, and one of her four candidate layouts is slightly too large for the space it has to fit. It is cheap and light, though, so she wonders whether to give it a poor mark for size and leave it in the comparison.

The trade-study-report skill in the Claude for Manufacturing plugin answers no. It treats an option that violates a hard requirement as "disqualified, not low-scoring." A hard requirement is one the design must meet outright, and the skill's examples of violations are exceeding the envelope, missing a mandatory certification and failing a pass/fail load case. Priya's oversized layout therefore gets no place in the ranking. It is recorded separately, with the violated requirement named, so that strong marks for cost and weight cannot carry it to first place on weighted total.